Moving an agent from the Claude API to Claude Platform on AWS, or to Claude Models on Google Cloud (Anthropic managed), does not take its web domain lists out of beta. Filtering `web_search` and `web_fetch` hosts through Managed Agents has Beta status on all three platforms, and these are the only ones that list it. A developer using the feature this way therefore needs the header required for Managed Agents, `managed-agents-2026-04-01`.